**Stopping trace headers while keeping Anthropic SDK spans**

If your HTTP client instrumentation already sends trace context and baggage headers, you can stop the Anthropic SDK from sending them with its requests and still receive its OpenTelemetry spans. Setting `ANTHROPIC_OPEN_TELEMETRY_PROPAGATION=false` does this. The underlying option is `propagation`, which starts out on. Rust calls it `OpenTelemetry::propagation()` and Go calls it `option.WithOpenTelemetryPropagation()`; the C# SDK is the only one that lacks it.